The most precise way to link a TRES Finance balance with a DeBank token is by contract on the same chain: lowercase the TRES `asset.contract.identifier`, lowercase the DeBank token `id`, and compare them. A symbol-plus-chain match ranks second, and a symbol-only match ranks third. This most-specific-first order for regular assets is defined in tres-asset-balance-validation, the balance-checking skill of the TRES Finance plugin for Claude Code.